Company intelligence and workforce analytics are the two subjects that one Claude marketplace plugin names as its focus. According to the listing, a user can look up companies and study their workforces, for example how employee headcount has changed over time. That plugin is called Aura, and its page is found at claude.com/marketplace/plugins/aura.